**How to define a subagent in the Python Claude Agent SDK**

A subagent is a separate agent instance that the main agent delegates a subtask to. For Claude Agent SDK applications, the recommended way to create one is in code, using the `agents` parameter.

1. Import `query`, `ClaudeAgentOptions` and `AgentDefinition` from `claude_agent_sdk`.
2. Build a dict that maps each subagent name to an `AgentDefinition`, and pass it as `agents`.
3. List the tools to auto-approve in `allowed_tools`. Claude invokes subagents through the `Agent` tool, and this example auto-approves `"Agent"` along with the others.
4. Iterate over the messages and print the one that has a `result` attribute.

```python
import asyncio
from claude_agent_sdk import query, ClaudeAgentOptions, AgentDefinition


async def main():
    async for message in query(
        prompt="Review the authentication module for security issues",
        options=ClaudeAgentOptions(
            allowed_tools=["Read", "Grep", "Glob", "Agent", "Bash(npm test *)"],
            agents={
                "code-reviewer": AgentDefinition(
                    description="Expert code review specialist. Use for quality, security, and maintainability reviews.",
                    prompt="You are a code review specialist with expertise in security, performance, and best practices.",
                    tools=["Read", "Grep", "Glob"],
                    model="sonnet",
                ),
            },
        ),
    ):
        if hasattr(message, "result"):
            print(message.result)


asyncio.run(main())
```

The four fields have separate jobs. Claude reads `description` to learn when to use the subagent. The `prompt` sets the subagent's behavior and expertise. The `tools` list restricts what it can do, and `model` replaces the default model for this subagent, here with `"sonnet"`.

The `hasattr(message, "result")` check prints only the final result. That output does not confirm that Claude delegated to `code-reviewer`, because Claude may have answered directly. To confirm delegation, detect the subagent invocation separately.